**One client class with a provider switch, or several?**

*I assumed Anthropic's PHP SDK had a single `Client` and that I'd flip some provider option to route it through a cloud. Is that how it works?*

No. Anthropic's official PHP SDK gives each route to Claude its own client class, four in all:

- `Anthropic\Client` talks to the Claude API.
- `Anthropic\Bedrock\MantleClient` talks to Amazon Bedrock.
- `Vertex\Client`, imported with `use Anthropic\Vertex;`, talks to Google Vertex AI.
- `Foundry\Client`, imported with `use Anthropic\Foundry;`, talks to Microsoft Foundry.

Choose the class that matches the platform where your application reaches Claude. They are also built differently: the first two with `new`, while the Vertex AI and Foundry clients have private constructors and come from `fromEnvironment()`.